**Event briefing: Anthropic's October 2026 webinar on the Cyber Verification Program**

*Title:* "Inside the Cyber Verification Program: Tiers, Migration, and Best Practices"

*Scheduled time:* October 14, 2026, 9:00–10:00 AM PT

*Format:* a live walkthrough, given by the team that runs the program

*Background.* The Cyber Verification Program (CVP) is Anthropic's program for verified security teams. It has three tiers, named Defense Access, Red Team Access and Specialized Access. Every Claude model class is included through those tiers, and that includes Claude Mythos.

*What the walkthrough was to show.* The hour was planned around the program's mechanics: the verification process, the way Anthropic assigns an organization to a tier, the work that falls under each tier, and the safe setup of access for a whole team.

*Announced agenda.* Anthropic listed four topics for attendees:

1. Getting verified for the access type that best suits an attendee's security work.
2. The use cases included through the CVP on Claude Mythos 5.1 and Claude Opus 5.5, together with how an organization's admins can apply access.
3. Practices recommended by Anthropic's Applied AI team.
4. What existing Glasswing and CVP members need to know about terms, migration and data retention.

The two models named on the agenda were Claude Mythos 5.1 and Claude Opus 5.5. The fourth topic was the one addressed specifically to current members, and it named both Glasswing members and CVP members.